Browser and computer toolset classes ship in Anthropic's Python and TypeScript SDKs, where they pass Claude's browser or desktop calls to a driver that the developer supplies. They are not available with Managed Agents. The supported route is the Messages API, where the toolsets carry beta status on select models. There the SDK's tool runner, `client.beta.messages.tool_runner` in Python or `client.beta.messages.toolRunner` in TypeScript, can run the agentic loop with a toolset instance passed in `tools`.